A retired engineer has finished the family history that he wrote with Claude Pro and wants to delete his Claude account entirely. Some of the money that he prepaid for usage past his plan's limits is still unspent, and he expects it to come back to his card.

It won't. That money is held as usage credits, the pay-as-you-go balance available on the Pro, Max, and Ultra plans, and any remaining credits are forfeited without a refund when an account is deleted. He should use the balance before deleting. Some other account changes are treated differently: credits bought directly from Anthropic are refunded on an in-place upgrade to Team, a move of a personal account to an organization, a closure with the Start fresh option, or a closure at a domain claim deadline.